**Q: I pointed `ANTHROPIC_BASE_URL` at our own proxy host and Remote Control in Claude Code became unavailable. That's deliberate rather than a bug, isn't it?**

Yes, it is deliberate. Claude Code 2.1.196 disabled Remote Control whenever `ANTHROPIC_BASE_URL` points at a non-Anthropic host, and your proxy counts as one. The change brought that setup in line with behavior that already existed: Remote Control was already disabled under these three variables.

```
CLAUDE_CODE_USE_BEDROCK
CLAUDE_CODE_USE_VERTEX
CLAUDE_CODE_USE_FOUNDRY
```

The condition for the base URL is specifically that the host is not an Anthropic one.